Claude Console workloads, and Claude API workloads authenticated with an API key, expose no message content through the Compliance API. One exception exists: flagged messages, which the Safety Cases API returns. The Activity Feed does cover these workloads' administrative and resource events, but for every kind of organization the feed records events only and never holds the text of prompts or responses.